# Three kinds of progress in Canopy, compared

The build plan for Canopy (`prompts/canopy/BUILD_PLAN.md` in the archived repository anthropics/riv2025-long-horizon-coding-agent-demo) specifies a JIRA-like project management app. Its integration tests check progress at three levels: the epic, the story with sub-tasks, and the sprint.

| Level | Scenario | How progress appears | Where it is checked |
|---|---|---|---|
| Epic | 4 | Percentage (33% if 1 of 3 children is Done) | Epic detail panel |
| Story with sub-tasks | 6 | Count: 0/3, 1/3, 3/3 | Story detail panel |
| Sprint | 9 | Charts and statistics | Reports and dashboard |

An epic groups other issues as its children. In scenario 4, a story and a bug are linked to the epic "User Authentication" through the Epic field, and the epic's detail panel must list child issues with their progress. The Roadmap view must draw the epic as a timeline bar, and that bar must reflect dates once a due date is set.

Sub-tasks are added from a story's detail panel. Scenario 6 requires each sub-task to have its own issue key. Its last step sets a firm rule: after all three sub-tasks are complete and the count reads 3/3, the parent story remains in its original status.

Sprint progress is examined after a sprint has been completed. Scenario 9 asks for a Burndown Chart with an ideal line and an actual line, and a Velocity Chart whose history includes the sprint and shows both sprints once a second is finished. The Sprint Report must list completed issues with commitment versus completion stats, and recent activity on the dashboard must show the sprint completion.